When an employee uses Claude through a company's Team or Enterprise plan, the account and everything stored in connection with it are managed by someone the organization has chosen. That management covers both the Work account itself and all of its associated data. On Claude for Work, Anthropic's name for these two plans, the designated person holding that responsibility is called the Primary Owner.